Usage tiers on the Claude API were consolidated into three on June 26, 2026: Start, Build and Scale. The same update raised rate limits, bringing Claude Sonnet and Claude Haiku limits level with Claude Opus at every tier. Most organizations moved to a higher tier, none received lower limits than before, and no action was required. The Claude Console displayed an organization's tier and current limits at platform.claude.com/settings/limits.